**31 days, 24 hours, or project-specific rules**

Thirty-one days is the longest window a single query for Claude token usage or cost may ask about, so a six-week review needs at least two calls. Minute-level detail is tighter: one call reaches 24 hours and no further. Breaking results down by claude.ai project or project tag brings separate rules for the date range, the bucket size, and `ending_at`. These ceilings belong to the beta Usage and Cost Analytics API and hold for its `/usage` and `/cost` endpoints alike. The 24-hour case is triggered by `time_bucket_width=1m`.